# Catalogue: Binder Gauntlet reference proteins by molecular format

The developability panel in Binder Gauntlet's back-tests (`anthropics/life-sciences`) has 16 marketed or clinical (M/C) and 8 research (R) proteins. Statuses below are public record and were not re-verified for the back-tests.

**Single-domain antibodies (all M/C).** Caplacizumab appears twice, in bivalent form and as one single domain. Trivalent ozoralizumab is marketed in Japan, bispecific vobarilizumab stopped after phase 2, and KN035 completes the group.

**Fv formats, meaning antibody variable regions (all M/C).** Brolucizumab is a single-chain Fv. Atezolizumab, durvalumab, avelumab and BMS-936559 enter as Fv constructs.

**Other small proteins (all M/C).** These are anakinra, aprotinin, desirudin and ecallantide.

**De novo proteins.** Neoleukin-2/15 (M/C), an interleukin-2 mimetic, is the parent of a clinical candidate discontinued in phase 1. DBL1_03 (PDB 7XYQ) and DBL2_02 (PDB 7XAD) are research binders of PD-L1. Top7 (R, PDB 1QYS) is a designed fold and not a binder.

**Adnectins.** Residues 244–340 of taldefgrobep alfa (M/C) form the adnectin domain of an Fc fusion whose phase 3 missed its primary endpoint. An anti-EGFR adnectin (R) comes from PDB 3QWQ.

**DARPins (both R).** H10-2-G targets HER2 (PDB 4HRN), and the consensus DARPin (PDB 2QYJ) is unselected.

**Affibody and anticalin (both R).** The anti-HER2 affibody ZHER2:342 is taken from PDB 3MZW, and the anti-CTLA-4 anticalin from PDB 3BX7.